To run its OAuth flow and cookie session, the sample Express server needs a client ID, a client secret, a redirect address and a session key. It reads them from the environment as `ZOOM_APP_CLIENT_ID`, `ZOOM_APP_CLIENT_SECRET`, `ZOOM_APP_REDIRECT_URI` and `SESSION_SECRET`. The redirect address is an HTTPS ngrok URL ending in `/auth`, and the session key is a random string that the developer generates.

```ini
ZOOM_APP_REDIRECT_URI=https://xxxxx.ngrok.io/auth
SESSION_SECRET=generate_a_random_string_here
```

All four values are defined in the `.env` file of the Hello World Zoom App, the Zoom plugin's quick-start example.